**Q: We're comparing our help desk tags against the ones Anthropic's customer-support plugin uses for triage. What buckets does it sort tickets into?**

The plugin's ticket-triage skill defines a category taxonomy, a fixed list of ticket types, with nine entries: Bug, How-to, Feature request, Billing, Account, Integration, Security, Data and Performance. Each category comes with a short description and a set of signal words, which are terms or phrases in a ticket that point toward that category. Performance, for instance, is described as "Speed, reliability, or availability issues," and its signal words include slow, timeout and latency. The skill tells Claude to assign every ticket a primary category from the nine and, optionally, a secondary category.